New to the cluster behind a birdwatching app's species-ID agents, a developer can't tell which pods do what, and she needs the main service's exact name to roll it back.

Labels answer this. Self-hosted Claude Managed Agents on Kubernetes marks its components with `anthropic.com/role`, whose values include `server`, `dispatcher` (the component that manages sandboxes) and `sandbox`. Selecting on the `server` role returns the server Deployment's name, which later rollback commands read from `$server`:

```bash
server=$(kubectl -n cma-server get deployment -l anthropic.com/role=server -o jsonpath='{.items[*].metadata.name}')
echo "$server"
```

The `echo` line is a check. When it prints nothing, she should confirm that `kubectl` points to the right cluster before continuing.